"In what order do the pieces go together?" asks a contractor hired to add live video to a Mac app for a cooking school. He has chosen the Zoom Video SDK but does not know whether to begin with the server, the windows or the call itself.

The macOS Video SDK skill in the partner-built Zoom plugin for Claude gives a primary implementation path of five steps:

1. The backend issues a short-lived Video SDK token.
2. The macOS app initializes the SDK and the event/delegate bridge.
3. The app joins the session and activates media controls.
4. The app maps participant/media events to desktop windows/views.
5. The app handles leave, shutdown and resource cleanup safely.

The path starts on the server, since the token comes from the backend. The windows he was thinking about appear at step four, after the app has joined, and the path ends with a safe exit.